Working through speed ideas for an insurance-claim summarizer on the Claude API, a developer keeps each one that helps and tests the next on top of it. The ideas tried last keep looking weak, and she wonders whether a different sequence would flip the outcome.

It could, which is why a measured latency search, run on an eval with an approved budget, compares each change with the baseline (the current setup) and not with the changes kept so far. That way the order does not decide the verdicts. Caching is settled first, and model, effort and thinking are swept together. Every other lever in the plan then gets one measurement, in the order of the workload's profile, using the cheapest route that can see the change. How the changes behave together is tested afterwards, in combinations switched on as sets.